Claude Opus 5.5 catches places where one uploaded document contradicts another during due diligence. One case is a risk factor in a company's 10-K, the annual SEC filing, that does not fit the revenue assumptions in its 10-Q, the quarterly filing. Another is an undisclosed regulatory requirement that changes a timeline. These checks depend on the documents being in Claude's context together, and any finding that would change a valuation should be confirmed against the filings themselves.